**Q: I've built a `ZoomCCItem` for Zoom Contact Center on iOS, and my understanding is that the identifier I fill in isn't the same for every channel. Have I got that right?**

That's right. A `ZoomCCItem` is populated with either `entryId` or `apiKey`, and the channel type you selected decides which one. The iOS lifecycle reference in the partner-built Zoom plugin (in Anthropic's knowledge-work-plugins repository) places this as step three of service initialization: build the item, select a channel type from `.chat`, `.video`, `.ZVA` or `.scheduledCallback`, then populate `entryId` or `apiKey` depending on the channel. After that, the pattern moves on to getting the service instance and setting its delegate.